**OTLP exporter for Anthropic SDK spans**

An OTLP exporter is the OpenTelemetry exporter you use to deliver the Anthropic SDK's spans to your observability platform. It takes the place of the console exporter, which only prints spans for a first look. Point the OTLP exporter at your platform; the OpenTelemetry docs cover the setup for each language, namely Python, TypeScript, .NET, Go, Java, PHP, Ruby and Rust.